The `googleAuth` option of `AnthropicVertex` customizes authentication in `@anthropic-ai/vertex-sdk`, Anthropic's TypeScript/JavaScript library for Claude on Google Vertex AI. It takes a `GoogleAuth` instance, a class imported from `google-auth-library`. This example sets a scope and points at a service account key file:

```js
import { AnthropicVertex } from '@anthropic-ai/vertex-sdk';
import { GoogleAuth } from 'google-auth-library';

const client = new AnthropicVertex({
  googleAuth: new GoogleAuth({
    scopes: 'https://www.googleapis.com/auth/cloud-platform',
    keyFile: '/path/to/service-account.json',
  }),
  region: 'global',
  projectId: 'my-project-id',
});
```